Late in the month, a PHP tool that words payment reminders for freelancers keeps retrying Claude requests that never succeed. The account reached its monthly spend cap, which returns the same 429 as a rate limit and keeps failing until access resumes. The Messages API adds the error code `enforced_spend_limit_reached` (Claude Managed Agents doesn't), and the code has its own class. That class is outside `Anthropic\Core\Exceptions`, and it goes first because `RateLimitException` catches it as a subclass:

```php
} catch (\Anthropic\EnforcedSpendLimitReachedException $e) {
    // spend cap: stop retrying
} catch (\Anthropic\Core\Exceptions\RateLimitException $e) {
    // other 429s
}
```

The same location and ordering rules apply to Java's `com.anthropic.models.EnforcedSpendLimitReachedException` (before `RateLimitException`) and Ruby's `Anthropic::EnforcedSpendLimitReachedError` (before `RateLimitError`).